Tomás, a hospital facilities planner, wants Claude Cowork to learn how he writes. He follows the setup for "Write in my voice," which produces a writing profile saved as a skill named /my-voice, and stalls at the first step. It suggests adding the Productivity plugin, but his admin manages plugins and this one is not available yet. He assumes he has to wait.

Waiting is unnecessary, since the plugin is optional for this workflow. It provides /memory-management so Claude can save what it learns about how someone works, but the starting prompt runs without it. Tomás skips the plugin step, adds connectors for his tools or points Claude at a folder of writing samples, and sends:

```
Read my sent messages and tell me about my tone and writing style.
```